**System message types in the Anthropic TypeScript SDK v1**

`SystemMessageParam` is one of three role types in the `MessageParam` union of `@anthropic-ai/sdk` v1, the TypeScript SDK for the Claude API. Its `content` is a string or text blocks, so an image block there no longer compiles. In `beta`, the system type also allows `tool_addition` and `tool_removal` blocks, alone has `clear_at` and `output_config`, and has optional `content`, meaning a `BetaMessageParam`'s `content` can be `undefined`. Only types changed, so `{ role: "user", content: "Hello, Claude" }` type-checks as before.